February 23, 2026 is the date from which joining an external meeting with a Zoom Meeting SDK bot takes a second credential alongside the JWT signature. One option is the Zoom Access Key (ZAK) token, which proves the bot is authenticated as a specific Zoom user. The other is the On-Behalf-Of (OBF) token, which attributes the bot to an attending user and is limited to one meeting ID. Before that date both were optional for external meetings. This requirement, "OBF or ZAK required for external meetings", is the final timeline entry in the bot authentication guide of the Zoom plugin in Anthropic's knowledge-work-plugins repository.